`ant --profile other-ws models list` runs a single command of the Claude Platform `ant` CLI under the named profile `other-ws`, a saved sign-in for another workspace. Setting `ANTHROPIC_PROFILE` inline does the same job. Neither line below alters the active profile, so the commands that follow go on using it.

```bash
ant --profile other-ws models list
ANTHROPIC_PROFILE=other-ws ant models list
```